**Adaptive thinking is enabled and `tool_choice` is `tool`. The call comes back fine but there's zero reasoning in the response. Bug?**

That is the expected behavior. The Claude API lets you combine adaptive thinking with `tool_choice` set to `any` or `tool`, the two values that force tool use. The forced response begins directly with the tool call and includes no thinking block, which matches what you're seeing.

Watch for one exception when you switch models. Models that don't support forced tool use reject it on every request, so `any` and `tool` won't work there at all. If the reasoning matters more to you than forcing the call, set `tool_choice` to `auto` and explain in the prompt when the tool should be called.